Reviewers under the Claude Code Migration Kit's dependency-map prompt do not return a verdict. For each sampled file they read its code, list its direct in-repo dependencies, and return rows with file:line evidence. Those rows are diffed against the map in both directions, revealing edges the script missed and edges it invented. Each discrepancy is checked against the actual line of code before the script is touched, and only a confirmed one counts.